Forty repositories sit under the GitHub organization that Helena administers, and she has been connecting Claude to them one by one, pasting the same credential each time. Both quick setup (`/install-github-app`) and manual setup of the Claude Code GitHub Action configure a single repository at a time, which explains the repetition.

An organization-wide rollout of the Claude Code GitHub Action, which runs Claude Code in GitHub workflows, takes three moves:

- Install the Claude GitHub App once at the organization level, picking all repositories or a selected list.
- Store the authentication secret as an organization-level Actions secret, so repositories don't each need a copy.
- Add the workflow file to every repository that should run the action, or define the job once as a reusable workflow that each repository calls.

Helena picks the reusable workflow, keeping one job definition for all forty repositories.